A self-hosted Claude Managed Agents server on Docker Compose can end up making model calls with a base URL, API key, or auth token taken from your shell. This happens because Compose forwards those environment values to the server. To avoid it during an upgrade, prepare the terminal you use for Compose commands by running `unset ANTHROPIC_BASE_URL ANTHROPIC_API_KEY ANTHROPIC_AUTH_TOKEN`.